**The `headless-360` URL suffix in a Claude Desktop Salesforce setup**

`headless-360` is the ending of the URL used by Salesforce's beta hosted MCP server. Organizations connect Claude Desktop to Salesforce through a managed MCP server entry, which an admin defines on the **Connectors** page under **Desktop 3P** in the Enterprise Admin Console or in the `managedMcpServers` key of a managed configuration. If that entry's URL ends in `headless-360`, the organization is on the beta. The current server for a production org is `https://api.salesforce.com/platform/mcp/v1/platform/headless`. Salesforce retires the beta server on March 8, 2027.